# How to vet a Claude Code plugin before installing it

Do the review first, for two reasons. An installed plugin can execute arbitrary code on your machine with your user privileges. Installing also enables it, unless its manifest or marketplace entry sets `defaultEnabled: false` and you have not turned it on yourself.

**1. Find where the marketplace comes from.** A marketplace is the catalog Claude Code fetches plugins from. Print the origin of each one, such as a GitHub repository or a directory:

```bash
claude plugin marketplace list
```

Continue with the remaining steps even for one of Anthropic's marketplaces, because a marketplace name does not reveal what each plugin in it does.

**2. Open the details pane.** Run `/plugin` in a Claude Code session and select the plugin. The **Will install** section lists its commands, agents, skills, hooks, and MCP and LSP servers when that data is available.

**3. Read the files that run code.** **Will install** shows that a hook exists but not what it runs. In the plugin's directory, read `hooks/hooks.json`, `.mcp.json`, and every file in `bin/`.

**4. Inventory a local clone.** This command reads the plugin's files without starting a session:

```bash
claude --plugin-dir <plugin directory> plugin details <plugin name>
```

**5. Check auto-update.** With auto-update on for the marketplace you install from, Claude Code updates the plugin in the background, and the files you just read can change on disk. The setting is per marketplace, so you can turn it off for one and leave it on for another.